Kofi maintains two prototype add-ons for the Model Context Protocol (MCP). He has given up on one idea outright, and the other has sat untouched since his group moved to different work. He wants to know how each one ends.

SEP-3392, the MCP Extension Lifecycle created 2026-09-25, gives two routes for extensions in the Experimental or Beta stage. As an Extension Maintainer (someone listed in the repository's `MAINTAINERS.md`), Kofi MAY withdraw the abandoned one, and it then moves to `specification/archived/`.

For the quiet one, the Core Maintainers MAY archive an Experimental or Beta extension that has had no merged change and no Working Group or Interest Group activity for six months. That rule names both kinds of inactivity together. These routes do not cover Stable extensions, which end through deprecation by an Extensions Track SEP.